Carlos tags agent sessions with a customer name and ticket number. After a teammate wiped all the tags from one session, his tracking page kept showing the old ones, even though it listens for change notices.

The tags are the session's metadata in Managed Agents on the Claude API, and the notice is the `session.updated` event, which the beta List Events endpoint (`GET /v1/sessions/{session_id}/events`) returns. Its `metadata` field is the session's full metadata bag after the update, and it is present when the update set non-empty metadata. It is absent in two different cases: when metadata was unchanged, and when it was cleared to empty.

When the field appears, Carlos replaces his stored tags entirely. When it is missing, the field alone can't tell him whether the tags stayed or were wiped, so his page must not read absence as "unchanged".